Midway through a Slack thread, Claude was about to run a step for Dmitri, a backend developer, and the step got stopped. Nobody on his team had blocked anything, so he assumed something was broken.

What he saw is how Claude Tag sessions work. They run in auto mode, where Claude's permission checker reviews each action Claude is about to take and can flag or stop it.

If the stopped action is routine, approved work for that channel, someone with admin access to the channel's **Advanced** settings can add an auto mode allow rule, a plain sentence that pre-approves one action there. The checker keeps reviewing everything else. Dmitri should request a narrow rule, because Claude then runs the named action in every channel the rule's scope covers without anyone approving it in the moment.